**How Claude picks scopes when a 403 names none**

Three places, in a fixed order, supply the scopes when an MCP server refuses a Claude tool call for missing permissions but doesn't say which ones. The scope from the `WWW-Authenticate` header seen at discovery time comes first. The protected resource metadata's `scopes_supported` is second, and the authorization server metadata's `scopes_supported` is third. This is Claude's normal scope selection, and it applies because a `403` carrying `error="insufficient_scope"` still triggers step-up re-authorization when the `scope` parameter is absent.